**If one of my background jobs hangs, will the Claude API cancel the async tool call eventually?**

It won't. With async tools on the Messages API, where you mark a call `"running"` and report later, your application runs the work and the API measures no timeout. Give each slow job its own time limit so that every call ends. Also make it respond to a stop signal from your application, and have that stop cover any child processes it launched. This Python stand-in shows the signal with an event:

```python
import threading

stop = threading.Event()

def run_tests(package: str) -> str:
    if stop.wait(timeout=10):
        raise RuntimeError("The test run was stopped.")
    return f"Output of the tests of {package}:\n227 passed, 1 failed (test_login)"
```

Call `stop.set()` when the loop exits.